**Writing announcements is honestly my least favorite part of the job, and now I need a whole series of them for our Claude Code rollout. Half the company reads chat and the other half only reads email. Do I have to draft everything from scratch?**

No. The communications toolkit for a Claude Code rollout supplies ready-to-send templates in three formats: Slack, Teams, and email. That covers your chat readers if they use Slack or Teams, and your email readers too. The templates span every stage of the rollout, so the toolkit is useful beyond the first announcement. You can open it from Claude Academy's "Set up and govern Claude Code" page, where it is listed with the rollout planning resources.